Tomás works in Claude Code cloud sessions and has installed a plugin there himself. A plugin with the same name also arrives from his claude.ai account, and he wants to know which copy wins and how to switch the account's copy off.

Claude Code 2.1.239 (August 21, 2026) settled this for cloud sessions. Plugins synced from claude.ai began showing as `name@synced`, which tells them apart from other plugins. They never override a same-named plugin that you installed, so the one Tomás installed stays in effect.

The release also made synced plugins work with the enable and disable commands. He replaces `<name>` with the plugin's name and keeps the suffix:

```
claude plugin disable <name>@synced
claude plugin enable <name>@synced
```